**Five mistaken beliefs about Agent Skills, corrected**

An Agent Skill packages instructions for Claude in a `SKILL.md` file that opens with YAML frontmatter. New authors may arrive with these assumptions.

**"A good name makes the description optional."** Both fields are required. The `description` cannot be empty and is capped at 1,024 characters, while `name` is capped at 64. Neither field may contain XML tags.

**"Any readable string works as a name."** `Sales_Report` is invalid twice over, for its capitals and for its underscore. The permitted characters are lowercase letters, numbers and hyphens, so `sales-report` fits the character rule. Reserved words are also excluded.

**"Claude will work out which MCP tool I mean."** It might not. When a Skill mentions an MCP (Model Context Protocol) tool as `create_issue` alone, Claude might fail to locate it and a "tool not found" error can follow. The risk is greatest with multiple MCP servers available. Writing the fully qualified name, `GitHub:create_issue`, avoids the error.

**"Common libraries are always there."** A line such as "Use the pdf library to process the file" assumes an installation that may not exist. Required packages belong in the instructions and should be verified as available. The platform matters here: claude.ai can install packages from npm and PyPI, whereas the Claude API has no network access and no runtime package installation.

**"One successful run proves the Skill is ready."** The pre-sharing minimum is three evaluations, and the Skill should be tested with each of Haiku, Sonnet and Opus.